A custom tool call that seems stuck may simply be waiting on you. In a Claude Managed Agents (beta) session running on a self-hosted sandbox, a call that requires your approval leaves the session `idle` with a `requires_action` stop reason, and no result arrives in the meantime. The missing piece in that situation is your tool confirmation. An unserved tool, one that no worker or client handles, is the other cause of this same symptom.